**Do spend limit requests follow the same header rule?**

They do. Requests that handle spend limits or user management through the Admin API's Claude Enterprise endpoints follow the convention of the rest of the Claude API, and so do calls to the Claude Enterprise Analytics API and the Compliance API. Their guides began showing this on September 1, 2026. Each such request should include the `anthropic-version` header.